Tenants of a property-management service upload photos of meter readings, and a fixed pipeline asks Claude to extract the numbers. No tenant ever types a message to the model. A developer is about to script a registration with Anthropic for every tenant.

She should check first. Those registrations are user profiles, the Claude Platform feature that lets Anthropic tell one end customer's requests apart from others. The tenants are end users, meaning people outside the company who use its product or service. If end users cannot direct or prompt the model, ask your Anthropic account team before creating any user profiles.

The account team is also the place to ask when Anthropic hasn't said that your platform needs user profiles, or when you are unsure about part of your product. In those cases, an organization with no account team asks Anthropic support.